**From `references/GUIDE.md` to a `skill://` URI**

A model that has loaded a skill from a Model Context Protocol (MCP) server and sees `references/GUIDE.md` should request `skill://<skill-path>/references/GUIDE.md` from that same server. It can do so because the host application told it the originating server and base URI, for instance in the output of the `read_skill` tool. Every read of this kind is checked by the host against the entry's `resources` array when one is present. The rule at work, from the illustrative host design of SEP-2640 (MCP Skills Extension, created 2026-04-23), is resolution against the skill's root directory, as on disk.